**`web_search_enabled`**

`web_search_enabled` is one of the Boolean entries in the `settings` array that the Claude Compliance API returns from `GET /v1/compliance/organizations/{organization_id}/settings`. It reports whether Claude can search the web in chat and Cowork, and it corresponds to the admin setting "Web search". Claude Code is excluded, so the value cannot be used to tell whether Claude Code searches the web.